**Quick check on Zoom Phone: removing one number from an auto receptionist and removing all of them use the same OAuth scope, correct?**

Correct. The Zoom plugin's granular scopes reference, in the `anthropics/knowledge-work-plugins` repository, maps both "Unassign a phone number" and "Unassign all phone numbers" to `phone:delete:auto_receptionist_number:admin` or `phone:delete:auto_receptionist_number:master`.

Going the other way, "Assign phone numbers" uses the `write` action on the same resource: `phone:write:auto_receptionist_number:admin` or `phone:write:auto_receptionist_number:master`. All three endpoints are tied to the resource `auto_receptionist_number`, a name distinct from the plain `auto_receptionist` resource used for the receptionist itself.